EFS, short for Enterprise Frontier Safeguards, has two starting points on Claude Platform on AWS and Claude Models on Google Cloud (Anthropic managed), and the work being covered decides between them. A company offering EFS to its customers starts in the Verification Portal, where an admin accepts the terms. A company that wants EFS for its own team's work in an internal organization skips the portal and contacts its Anthropic account team.